**Parallel MCP requests keep their MRTR data separate**

Suppose an MCP client has a `tools/call` and a `resources/read` in flight together, and the server answers the tool call by asking for more input. What came back in that answer belongs to the retried tool call alone, and the 2026-07-28 specification prohibits applying it to the resource read or to any other concurrent request. This restriction in Multi Round-Trip Requests (MRTR) covers both fields of the `InputRequiredResult`, namely `inputRequests` and `requestState`.